Claude Consumption Units are the billing unit for Claude Managed Agents on Claude Platform on AWS. There, both kinds of session charge, tokens and runtime, convert to Claude Consumption Units at the standard rate. Claude Models on Google Cloud (Anthropic managed) is another platform that bills usage in Claude Consumption Units.